**Decision guide for the postmortem-report skill**

The postmortem-report skill belongs to "Ship Your First Managed Agent", a workshop sample in Anthropic's anthropics/cwc-workshops GitHub repository, and it records how the workshop's fictional SRE team writes a postmortem PDF. It settles the following decisions for the agent.

**Does the skill apply?** It does when the request is for a postmortem, an incident report, a write-up to share, or a PDF of what happened.

**Which tool should produce the PDF?** Speed decides. According to the skill, the sandbox offers pandoc and LaTeX as well as Python with matplotlib and pandas, and multi-page output is available through `matplotlib.backends.backend_pdf.PdfPages`. The instruction reads: "Use whichever you can do fastest."

**Should the script be revised after it runs?** Only an error justifies a fix. The agent writes a single script and runs it.

**Should the agent look at the rendered result?** No. The skill says not to render the PDF to images for inspection.

**How long should the report be?** It should have two to four pages.

**What if the title or a table cell is too long?** The agent wraps it, because everything has to stay inside the page margins and nothing may run off the edge.

**What goes in the chat afterwards?** Once the PDF is built, the agent names the file for the user in a sentence or two. Pasting the report into the chat is ruled out.